**I'm writing an MCP server whose tool list changes while it runs. Will Claude Code users have to reconnect each time to see the new tools?**

Not if your server sends `list_changed` notifications. Claude Code 2.1.0, released on January 7, 2026, added support for these MCP notifications, which allowed MCP servers to update what they offer dynamically without requiring reconnection. The support extended past tools to three kinds of items: available tools, prompts and resources. Have your server send the `list_changed` notification when its offering changes. Users on versions of Claude Code before 2.1.0 don't have this support, and they can check their version with `claude --version`.